Each renovation project in a contractor's planning assistant gets one long-running message thread on the Claude API. On a kitchen job, one request is declined. After that, questions about tile quantities and paint colors are declined as well, and the contractor assumes the assistant is broken.

What happened follows a general rule for Claude API refusals, the responses in which Claude declines a request: a conversation that still holds the declined turn keeps getting refusals from the same model. In other conversations, the developer can remove that turn, rephrase it, or continue on the model that answered a retry.

For a message thread, the way out is to start another thread. The planning assistant should notice when `stop_reason` is `refusal` on the later turns, open another thread for the kitchen project, and send the contractor's next questions there.